**Removed names and silent mocks: two kinds of work in the `anthropic` Python SDK 1.x upgrade**

Most edits in a move from `anthropic` 0.x to 1.x are mechanical, and once 1.x is installed a type checker such as `pyright` or `mypy` flags nearly all of them. A text search builds the checklist, and the checker's output serves as a cross-check.

Imports are the easiest group to list. Six names were renamed or removed, and for four of them the module they come from is part of the signal:

```python
from anthropic import ProxiesTypes, Transport
from anthropic._types import AsyncTransport, ProxiesDict
```

The second line reaches into `anthropic._types`, a private module, so a project's imports from it deserve a check. The other two names on the list are `BetaBase64PDFBlockParam` and `READ_MAX_BYTES`.

Raw-response code forms a neighbouring group. The class `LegacyAPIResponse` is gone in 1.x. Searching for that name and for `_legacy_response` turns up the annotations and imports that still refer to it, while `with_raw_response` locates the call sites that request a raw response.

HTTP mocks are a different kind of problem, because their failure makes no noise. SDK 1.x sends requests through `httpx2`, the maintained fork of `httpx`. A mock that works by patching `httpx` no longer sees those requests. Any test built on `respx`, `pytest_httpx` (look for `httpx_mock`), `vcr` or `MockTransport` therefore goes on the review list, and each one has to keep testing something real after it is edited.